Refusals and the token limit are two events that can end a Claude API response early, even when the request uses structured outputs to ask for JSON that follows a schema. In either case the content may not be the finished object that the parser expects. The response's stop reason is the thing to examine, and the order matters: look at it first, then parse. When the response is streamed, the stop reason appears in the `message_delta` event, which should be checked before the output is used.